`setup` is a binary shipped inside the `mcp-proxy` image for MCP tunnels on Claude Platform (research preview), and its canonical name is the setup component. With programmatic access it authenticates over Workload Identity Federation, fetches the tunnel token, generates a CA and server certificate, and registers the CA with Anthropic. It also provides `renew-cert`. Helm deployments run it as the setup Job, a pre-install hook, and in Compose it is the `setup` service, a profile.